**Q: I've been running Litmus Edge for years and I'm curious about the Litmus MCP plugin for Claude. My guess is it's basically a read-only viewer for live tag values. Is that about right?**

That guess is too narrow. Reading live values is one item among several. According to its Claude marketplace listing, Litmus MCP gives Claude access to your Litmus Edge deployment to do five things: browse DeviceHub devices and tags, read real-time and historical process data, manage Digital Twins, inspect system health, and "reach the full Litmus SDK surface." So historical data is covered alongside current readings, and the listing uses the verb "manage" for Digital Twins, which goes beyond viewing. Access runs through a Litmus MCP Server that you host on your own network.